Marcus, who tracks budgets for a university lab, tries to label a Claude project with a new grant name and gets HTTP 400 with `tag_value_not_on_list`. The grant is real; it just started last week.

That error code from Update Project Tags (Claude Admin API, beta for eligible Claude Enterprise organizations) means the tag key is restricted: it takes only the active values on its list, or the value the project already has, and the grant name is neither. The fix is to add the grant name to the key's list first and then repeat the request. If the name is on the list but archived, it has to be made active again in claude.ai's settings before the update will succeed. A project that already holds a given value can keep it under this rule.